Published artifacts from Claude Tag, which is Claude working in a team's Slack channels, are pages hosted on claude.ai. Anything that reaches one is held by Anthropic. It stays there until one of two things happens: the channel's scope is removed, or the organization's retention rules for shared artifacts delete it.